Matching problem sets do not guarantee matching test conditions in Anthropic's 463-problem SWE-bench Pro comparison. Claude Opus 5.5 and Claude Fable 5.1 were graded with network access, whereas the third model's grading containers had none. That model ran just once at each of two effort settings, `low` and `high`. Its dollar figures are also only estimates, since pricing was worked out from per-attempt token totals and not request by request. These caveats apply to Claude Fable 5.2.